**`read_doc_contents`: how a tool is declared with `@mcp.tool`**

`read_doc_contents` is an example MCP tool, written for version 1 of the MCP Python SDK, that lets Claude read a document by its ID. The `@mcp.tool` decorator receives a `name` and a `description`, and the parameter carries a type hint plus a pydantic `Field` description. In the code, `mcp` is a `FastMCP` server and `docs` is a dictionary of document IDs to content strings.

```python
@mcp.tool(
    name="read_doc_contents",
    description="Read the contents of a document and return it as a string."
)
def read_document(
    doc_id: str = Field(description="Id of the document to read")
):
    if doc_id not in docs:
        raise ValueError(f"Doc with id {doc_id} not found")

    return docs[doc_id]
```

The tool is named `read_doc_contents` even though the function is `read_document`.